To test a karaoke-venue booking tool offline, a developer writes a fake server that imitates the call for listing agents. Going by the terminal command's spelling, he registers a route with "beta" in the path, and it never matches.

The `ant` CLI doesn't put that word in the URL. `ant beta:agents list` sends a `GET` request to `/v1/agents` on `api.anthropic.com`. The `beta:` prefix marks agents as a beta resource, and its effect on the wire is a header that the CLI adds automatically. Running the command with `--debug` prints the request to stderr:

```text
GET /v1/agents HTTP/1.1
Host: api.anthropic.com
Anthropic-Beta: managed-agents-2026-04-01
```

His stand-in route should therefore be `GET /v1/agents`, with the beta opt-in expected in `Anthropic-Beta`. The global `--base-url` flag overrides the API base URL for a command.